**Q: I've seen context7 and Playwright mentioned together in Claude Code setup advice. I thought context7 was the browser testing one. Is that how the recommender treats it?**

No. In the claude-automation-recommender skill, part of Anthropic's claude-code-setup plugin, Playwright is the MCP server for browser automation and testing, and it is recommended when a frontend has UI testing needs. The context7 MCP server provides live documentation lookup, and the skill recommends it when a project uses popular libraries such as React or Express. An MCP server here means an external tool integration for Claude Code. A React project with UI testing needs matches both signals: context7 for the library's documentation and Playwright for browser testing.